An engineering manager at a travel startup worries that one routine Claude Code update could switch his whole department to a newer model on the same day.

His team runs Claude Code v2.1.307 or later with Claude Models on Google Cloud (Anthropic managed), the Claude API that Anthropic operates through the company's Google Cloud project. For team deployments, the remedy is pinning model IDs, so an update does not shift everyone at once. He adds these entries to the `env` block that already contains the three provider variables:

```json
{
  "env": {
    "ANTHROPIC_DEFAULT_OPUS_MODEL": "claude-opus-5-5",
    "ANTHROPIC_DEFAULT_SONNET_MODEL": "claude-sonnet-5-5",
    "ANTHROPIC_DEFAULT_FABLE_MODEL": "claude-fable-5-1",
    "ANTHROPIC_DEFAULT_HAIKU_MODEL": "claude-haiku-4-5-20251001"
  }
}
```

These values are examples. He replaces them with whichever Claude API model IDs the team wants.